**Q: I support Claude Desktop on 3P users. My understanding is that project memory notes survive when someone removes an import, and that I can restore them. Still accurate?**

Only before version 20.24353.0. In those earlier versions, clicking **Remove** under **Import history** leaves the deleted projects' memory notes on the computer without showing them in the app, and an administrator can restore them. A session that the user started in such a project no longer belongs to a project.

In Claude Desktop 20.24353.0 or later, **Remove** deletes a project's memory notes with the project, so notes that aren't in the new export file are lost. These versions also keep a project in which the user started a session.